**Which models?** is the first of five fields on the Claude Console's **Request higher limits** form for Claude Platform on AWS, and all five must be filled in. **Peak tokens per minute** follows it. **What are you building, and why do you need higher limits?** takes the use case and is also where you ask for a higher tier or spend cap. **Expected monthly spend** takes a whole number of US dollars, and **Contact email** takes one address. Rough estimates are acceptable for the numbers.